**Which Claude Platform 101 lesson matches your question?**

The Claude Academy course Claude Platform 101 sorts its lessons into named parts. This guide maps common questions to the part and lesson title to open.

*You want an introduction to the platform, you have never called the API, or you are unsure which model to pick.* Start with the opening part, "What is the Claude Platform?". It contains a lesson of the same name, then "Your first API call", then "Choosing the right model".

*Your question is about the agent loop, tool use or thinking.* Go to "Teaching your agent". Each topic has its own lesson there: "The agent loop explained", "What is tool use?" and "What is thinking?".

*You are looking for built-in tools, Skills, MCP or context management.* All four sit under "Extending your agent", in lessons titled "Built-in tools", "Skills", "MCP" and "Context management".

*You have heard of Managed Agents and want to learn what they are or build one.* The part called "Managed Agents" has two lessons, "What are managed agents?" and "Building your first managed agent".

Two titles are easy to confuse because both mention tools. "What is tool use?" is in "Teaching your agent", while "Built-in tools" opens "Extending your agent". Someone searching for one under the other heading will not find it.